# Design note: when Claude Code leaves an existing marketplace in place

Claude Code registers plugin catalogs, called marketplaces, by name. Three situations end with the currently registered marketplace staying where it is, even though another source is in play.

**A user names a new source at install time.** The plugin install command accepts `--marketplace <source>`, both in a session and from the shell. If the catalog at that source has the same name as a marketplace already added from a different source, Claude Code doesn't replace the existing one and doesn't install the plugin. The message looks like this:

```text
Marketplace "acme-tools" is already added from a different source (github:acme/plugins). To use this source instead, remove that marketplace first with /plugin marketplace remove acme-tools.
```

The choice belongs to the user. `/plugin install <plugin>@<name>` installs from the marketplace already present, while `/plugin marketplace remove <name>` followed by a retry switches to the new source.

**The organization's source can't be reached.** For a marketplace declared in managed settings, Claude Code performs the replacement itself, but not while the declared source is out of reach. It reports `Marketplace "<name>", which managed settings declare, stands from another source and cannot be taken back while its declared source is unreachable`. The user restores access to that source, asking the administrator if it's unknown, and starts a new interactive session.

**The record of installed plugins can't be read.** Claude Code reads `installed_plugins.json` before swapping in the organization's marketplace. A failed read produces `The list of installed plugins (installed_plugins.json) could not be read, so marketplace "<name>", which managed settings declare, cannot be taken back from another source`.